`async with AsyncAnthropic(...) as client:` opens the Anthropic Python SDK's async Claude API client as an async context manager, and the code inside the block uses `client`. The class is also available as `anthropic.AsyncAnthropic()` for ordinary assignment. Unless a different HTTP client is passed in, it sends requests over the default httpx2 backend.

```python
from anthropic import AsyncAnthropic

async def main():
    async with AsyncAnthropic() as client:
        ...
```